`code-reviewer` carries out general code review against project guidelines within Anthropic's PR Review Toolkit plugin. It checks compliance with the project's CLAUDE.md file, looks for style violations, detects bugs and reports code quality issues. The plugin's README names three times to use it: after writing or modifying code, before committing changes, and before creating pull requests. "Review this code before I commit" is among its sample triggers.